**Q: I'm new to this. I'd like my Zoom bot to say hello in chat, react when people type commands, and notice people coming and going. How does that work in the Windows Meeting SDK?**

Two controllers cover it in the advanced bot example from the partner-built Zoom plugin's Windows Meeting SDK guide, which lives in Anthropic's knowledge-work-plugins repository. To respond to commands, the bot registers a listener (an object the SDK calls when events occur) on `IMeetingChatController` with `SetEvent()`, and it posts a message with `SendChatTo()`. To track who joins or leaves, it registers another listener on `IMeetingParticipantsController`. Both controllers come from the meeting service object, `meetingService`.

```cpp
IMeetingChatController* chatCtrl = meetingService->GetMeetingChatController();
chatCtrl->SetEvent(new ChatCommandListener());
chatCtrl->SendChatTo(L"everyone", L"Bot is ready!");

IMeetingParticipantsController* participantsCtrl = meetingService->GetMeetingParticipantsController();
participantsCtrl->SetEvent(new ParticipantsEventListener());
```